Claude Code launched normally after you ran `claude --plugin-url https://example.com/my-first-plugin.zip`, yet the plugin isn't there. A failed download or an invalid `.zip` archive doesn't stop startup; Claude Code continues without the plugin and records a plugin load error. To read that error, run `/plugin` to open the plugin manager and go to its **Errors** tab.